**Q: Our chat app lets people go back and fix a typo in an old message, and we resend the whole history. It runs on Claude Sonnet 5. Will that survive a move to Claude Sonnet 5.6?**

Plan on reworking it. On Claude Sonnet 5.6, edits to earlier turns of a conversation return errors by default. It ranks among the biggest changes for Messages API code coming from Claude Sonnet 5, and equally for code coming from Claude Sonnet 5.5 or Claude Haiku 5.5.

The rule is tied to thinking blocks: when you send them back in a later request, everything that precedes them must stay unchanged. A request that breaks this can return a 400 error. Thinking can't be disabled on Claude Sonnet 5.6, so switching it off is no way around the rule.